**`tools` clearly has something named `wait` in it, with my own schema and handler. Shouldn't that satisfy async tools?**

The name alone isn't enough. The Claude Messages API doesn't count a custom tool called `wait` as the wait tool. If `messages` contain a running result (`status: "running"`) or a late result (a further result for a call that already has one), and your custom tool is the only `wait` in `tools`, you get a 400 containing `a request with a running or late result needs an entry for the wait tool`.

Fix it in order. First rename the custom tool, and rename its earlier calls in `messages` to match. Then declare the wait tool in `tools`. On a message thread, a continue request can't send `tools`, so replay the conversation in a new create request.